**Q: I'm new to managing engineers. I figured my most productive people would obviously be the first to adopt coding agents. Does DoorDash's experience back that up?**

Not reliably, according to DoorDash co-founder and CTO Andy Fang. In an Office Hours conversation with Boris Cherny, creator of Claude Code at Anthropic, Fang said it is hard to predict who the early adopters and power users of coding agents will be. He attributed this to how disruptive coding agents are to a person's workflow. Some people who might be very productive in their current setup initially resist, he said, while others you would not have guessed embrace the tools. Fang made the point while agreeing with Cherny's usual advice to give everyone tokens, since nobody knows who the innovation will come from.